How long does a cache entry for the advisor model's prompt last? In the Claude API's beta advisor tool (`advisor_20260301`), each advisor call writes an entry at a chosen lifetime, which lets subsequent calls in the same conversation read the stable prefix. The default lifetime is `"5m"`, and the alternative is `"1h"`. The choice is made with `ttl` in the tool definition's `caching` field, as in `"caching": {"type": "ephemeral", "ttl": "1h"}`; without `caching`, the advisor prompt is not cached.